Taking an uploaded plugin out of a Claude Team or Enterprise organization's manual marketplace is a deletion done in settings. Go to Organization settings > Plugins & skills, open the "Inventory" tab, and delete the plugin there. Setting its installation preference to "Not available" is different: that hides the plugin from members without deleting anything.